Before approving a move to Cloudflare Workers, a tech lead named Marcus asks his team two things. Who will write the code that carries messages over HTTP and keeps track of sessions? And will their notes on designing good tools for Claude become useless on the new platform?

The `build-mcp-server` skill in Anthropic's mcp-server-dev plugin answers both. `McpAgent`, Cloudflare's wrapper for MCP servers on Workers, handles the streamable-HTTP transport, session routing and Durable Object plumbing, so nobody on the team writes that layer. Their own code only touches `this.server`, which is the same `McpServer` class from the SDK package `@modelcontextprotocol/sdk`. Because that class is the same, everything in the skill's `tool-design.md` and `server-capabilities.md` reference files applies unchanged to a Workers deployment.